**What precedes a `mirror_error` message**

A `mirror_error` message in the Claude Agent SDK for TypeScript signals that a batch being mirrored to external session storage failed and was dropped. As of release 0.2.119, the SDK first makes as many as 3 retries, separated by short backoff, before giving up on the batch. The call being retried is `SessionStore.append()`, part of the `sessionStore` option that shipped as alpha in 0.2.113.